**Decision guide: can a verification program follow you to a cloud provider?**

An admin who is moving an organization from Claude Enterprise to Claude Desktop on a cloud provider should check each access program and restricted model against the target platform. Every program lists the platforms that it supports.

**If you rely on the Life Sciences Verification Program:** the program is in beta and is not yet available on third-party platforms. Access under it stays on Enterprise plans, Team plans and the API, so that work cannot move to a cloud provider for now.

**If you rely on the Cyber Verification Program (CVP):** link each cloud account in the Verification Portal, for which you need an Anthropic account even if all of your usage is on a cloud provider. The rest depends on the provider.

- *Amazon Bedrock:* availability is limited, so check who is eligible in the Cyber Verification Program article before building a plan around it. The account to link is the AWS account.
- *Google Cloud's Agent Platform:* link the Google Cloud project. Accept the Advanced AI Safety Addendum, and then enable advanced AI capabilities and data sharing for every model and location in use.
- *Azure:* link the Azure subscription.

**If you rely on a particular model and are unsure of its status:** look it up in Covered Models, which lists the models that are available only through limited access programs like these. The model's own page then shows which platforms offer it.